A vendor's question about a contract amendment lands with Marcus, a junior commercial counsel, who is unsure whether a standard reply is safe or whether the matter needs individual attention. He runs `/legal-response vendor`, a command from Anthropic's Legal Productivity Plugin that drafts replies from templates.

The part of the output that addresses his doubt is headed "Escalation Check". Escalation triggers are characteristics of a situation that mean a templated response should not be used, such as potential litigation or a reply that could create a binding legal commitment or waiver. The Escalation Check has two possible contents: a confirmation that no escalation triggers were detected, or the flagged triggers together with recommendations. It appears after the response body and before the Follow-Up Actions list, so Marcus reads it alongside the draft. The plugin assists with legal workflows and does not provide legal advice.